# Decision guide: handling a returned analytic in Claude for Financial Advisors

The questions below follow the "Reading platform analytics" rules in Anthropic's Claude for Financial Advisors plugin, a set of skills that draw live data from an advisory firm's tools by way of third-party connectors. The plugin is a reference implementation that is not actively maintained or monitored, and it offers educational and operational support for advisors, not investment, legal or tax advice.

**Did a connected platform compute this result about a portfolio and return it?**
If so, the rules apply, because they cover every such figure and finding. The categories they list are:

- the portfolio's allocation and closest model
- its risk
- its stress scenarios
- its fund health and fund ideas
- an exposure breakdown by asset class

**Is the question how risky one portfolio is relative to another?**
Claude is directed to the active risk that the platform reports for the two portfolios as a pair, such as its tracking error. Having a volatility figure for each portfolio does not supply the answer, since the rules state that relative risk is "never two volatilities subtracted."

**Has the platform surfaced a model or a fund as an idea?**
That idea is the platform's option. Claude is told to attribute it to the platform and to describe it as something the platform is offering. It is never to be presented as Claude's own recommendation. In this plugin's division of roles, the advisor is the one who exercises judgment, makes the recommendation and gives the advice.